An educator who wants colleagues to retrace the path of AI Fluency for pK-12 Educators does not have to build slides from scratch. A prepared workshop deck exists, along with a guide for the person facilitating and exercises organized by grade band, and the presenter still leads the room in their own voice. These resources come with AI Fluency for pK-12 Train the Trainer on Claude Academy.